**Worked example: a 100-person Agent Battle on Google Cloud Run**

Suppose a host plans a 100-participant session of Agent Battle, the Claude Managed Agents Minecraft workshop demo in anthropics/cwc-workshops, and wants to use GCP. The event server, which runs the leaderboard and relays agents to bots, deploys like this:

```bash
gcloud run deploy agent-battle \
  --source . \
  --region asia-northeast1 \
  --allow-unauthenticated \
  --min-instances 1 --max-instances 1 \
  --set-env-vars WORKSHOP_KEY=$(openssl rand -hex 16),MC_SEED=611578087908456433,EVENT_NAME="Agent Battle — Tokyo" \
  --set-env-vars ADMIN_KEY=$(openssl rand -hex 16)
gcloud run services update agent-battle --region asia-northeast1 \
  --set-env-vars PUBLIC_URL=https://<printed-url>
```

The first command supplies the required `MC_SEED`, the world seed everyone shares, and the optional `EVENT_NAME` shown on the cast view. The second sets the recommended `PUBLIC_URL`, used in the join panel and share block, once the address has been printed. `PORT` defaults to 8888 and `DATA_DIR`, home of the board snapshot, defaults to `./data`. `REPO_URL` and `REPO_DIR` are optional values for the join panel and QR code.

Both instance flags are 1 because board state is held in memory and on local disk. Cloud Run offers no persistent disk, so the host relies on Download backup in the admin panel.

A single instance suffices by the README's account, which says one small instance comfortably handles 100 participants. The 100 bots hold one WebSocket each, every running agent sends about 1–10 small JSON tool calls per minute, and browsers poll the cast view every 2–10 seconds.

One platform limit remains. The README notes that Cloud Run caps WebSocket connections at 60 minutes. Bots reconnect on their own, and a cutoff that lands mid-run produces a few seconds of "bot offline."